**Listing subagents after reloading plugins (TypeScript Agent SDK)**

A plugin reload can leave a session with different subagents than it started with, and an application that displays them needs the current set. In the TypeScript Agent SDK, that set comes back from `reloadPlugins()` itself, in the `agents` array of its `SDKControlReloadPluginsResponse`. Asking `supportedAgents()` again gives the wrong answer for this purpose, since that method continues to report the list taken when the session was initialized.